**Q: I keep seeing "Trusted Devices" mentioned. If it's switched on, will I have to verify my device just to chat with Claude or run Claude Code in my terminal?**

No, its scope is narrower than that. Trusted Devices requires a verified device before you can view or steer Remote Control sessions from claude.ai, the Claude mobile apps, or Claude Desktop. Remote Control is the Claude Code feature that lets you continue a session running on your own machine from another device.

The setting covers two things: Remote Control in Claude Code and Computer access in Cowork. Regular Claude chat, Claude Code in the terminal, and API usage are unaffected. Trusted Devices is offered on Pro, Max, Ultra, Team, and Enterprise plans and is off by default.